A developer at a podcast network hard-coded three steps, "Collect, Summarize, Publish", into the progress bar for an agent that processes the back catalogue's transcripts. The agent's jobs don't always have those steps, and the bar misleads the editors.

Claude Managed Agents (beta) reports the steps itself. When an agent with dynamic workflows starts a workflow run, the `workflow_run.created` event includes `phases`, the list of phases the workflow declares. Every entry has an `id`, a `name` and a `description`. The developer builds the bar from that list, showing `name` as the step label and `description` as its detail text, and stores each `id`, because the later `workflow_run.phase_started` and `workflow_run.phase_ended` events refer to a phase by `workflow_run_phase_id`.

The list can be empty, and a listed phase may never start, so the bar needs to tolerate both cases.